**What happens to traffic the moment an Owner revokes a certificate authority on a Claude Enterprise MCP tunnel? And if we regret it, can we simply put it back?**

Requests fail immediately on any install of the tunnel that still uses that certificate authority (CA). They keep failing until one of two things happens: an Owner adds the CA again, or the engineer who runs the tunnel stack replaces it.

Putting it back has a firm limit. Never add a CA again if its key could be exposed. In that situation, replacement is the option that remains. So before revoking a CA during a leak response, compare it against the engineer's list of CAs that installs use or that a proxy might still serve.